**Can't I just compare two Claude models' prices to get the exact saving from switching?**

A price comparison leaves out quality, and Claude API spend is judged by cost per completed task. A cheaper model that fails still bills its tokens and then the retry. Until your eval has run, the quality cost of a model switch or a change in effort level is unknown, so the savings ceiling (the most the change could save) is carried as a range. To size it, take Anthropic's published tradeoff curves from the Cost Optimization page and apply them to the places where your workload's spend is most concentrated. Model choice and effort trade intelligence for cost, so apply them only after the application's owner explicitly accepts the measured quality cost.